**Prerequisites for the SAST Evaluation Tool in claude-code-security-review?**

Three pieces of software are required to run the SAST (Static Application Security Testing) Evaluation Tool from Anthropic's anthropics/claude-code-security-review repository, which evaluates the Claude Code Security Reviewer on single GitHub pull requests:

- Python 3.9+
- Git 2.20+, needed for worktree support
- The GitHub CLI, `gh`, used for API access

The Git minimum is tied to how the tool operates: it manages repositories with git worktrees, creating a lightweight worktree for each pull request it evaluates. Besides this software, the tool needs the `ANTHROPIC_API_KEY` environment variable for Claude API access.